**Q: I get a 403 when listing Claude Tag Bundles. Does that status always mean the same thing?**

It doesn't. The Claude API's beta List Bundles endpoint, `GET /v1/organizations/claude_tag/bundles`, has four method-specific errors, and all four use HTTP status 403:

- `api_key_scope_missing`
- `claude_tag_writes_not_enabled`
- `compliance_configuration_restricted`
- `organization_level_scoped_api_key_required`

Because they share a status, the number 403 can't tell you which one you hit. Look in the response body, where the code appears as the value of `error.details.error_code`, and compare it with this list. The endpoint can also return the Claude API's general HTTP errors, as any method can.